Saturation, in the enumeration phase of Anthropic's asset-comps skill (anthropics/life-sciences repository), has three requirements. First, multiple strategies have been tried: a trial registry search by indication paged through all results, ChEMBL target and drug searches for the subject drug's target and related pathway targets, web searches for competitive landscape overviews and treatment guidelines, and sponsor searches. Second, cross-validation searches such as "[indication] competitive landscape [current year]" and "[target] pipeline" return no new names. Third, coverage spans same-target drugs, standard-of-care drugs, the Phase I/II/III pipeline, withdrawn or failed programs, non-US programs, and private-company and academic programs.